**Must I clear `ANTHROPIC_API_KEY` on a shared host before using a token in PHP?**

*Another job on the same machine needs that variable. I remember the PHP SDK attaching the environment's key even when I supplied my own token.*

Your memory fits the older releases, which did send the environment's key alongside the token. The Anthropic PHP SDK release for Claude API version `2026-10-21` stopped doing that, so the variable can stay.

Once you give `Anthropic\Client` one credential (`apiKey`, `authToken`, or `credentials`), it uses that one and looks nowhere else. It reads no credential from environment variables and none from a profile on disk.

```php
// ANTHROPIC_API_KEY is set, but only the token is sent
$client = new Client(authToken: $token);
```

Code that silently depended on the environment's key traveling with the token will no longer get it.